**Why routine work can cost more than it needs to in Claude Enterprise**

Most members who begin a new task simply use the model shown to them. If that is the most capable model, routine work is usually happening in the most expensive place, since token use, and with it running cost, varies from model to model. A Claude Enterprise organization concerned about spend has two settings to turn to. Changing the default model, the one new conversations start on, redirects the bulk of spending. Limiting which models a group can reach, a model restriction, caps that group's spend per interaction.